Someone who wants to review RingCentral calls, voicemail, SMS and faxes from Claude, or to find a colleague, can add a plugin built for that work. The same plugin handles the management of messages, tasks, notes, events, teams, webhooks and Adaptive Cards, so it spans both RingCentral phone and Team Chat. It is named RingCentral and appears among the plugins in the Claude marketplace on claude.com.